**Handing one turn to an older model and coming back**

An application may route a turn to Claude Fable 5 or Claude Opus 5 in a conversation otherwise served by Claude Fable 5.1. While the older model is answering, the Claude API leaves out only Claude Fable 5.1's `thinking` blocks and retains the older model's. Once Claude Fable 5.1 resumes, the early blocks and the older model's block are readable, and newly minted blocks are valid despite the intervening turn. The condition is that the client preserves the whole history. This pattern, observed through four turns, is called a round trip.